Rafael added a link to his team's repository in the bar at the bottom of Claude Code. A colleague using the same script can click it in iTerm2, but nothing happens for Rafael in Terminal.app, and a third teammate has trouble over SSH.

Links in the Claude Code status line are printed as OSC 8 hyperlinks, a terminal escape sequence, and the terminal has to support them. iTerm2, Kitty and WezTerm do. Terminal.app does not support clickable links, so Rafael needs to run Claude Code in a terminal that has OSC 8 support.

His teammate's case has a different likely cause: SSH and tmux sessions may strip OSC sequences, depending on configuration. Clickability also depends on whether Claude Code detects hyperlink support in the terminal and on how the script prints the sequence.